A short name that resolves to a longer, dated ID exists only for Claude models older than the 4.6 generation, where it is a convenience pointer called the Claude API alias. From the 4.6 generation on there is nothing to resolve: the alias and the ID are the same string, as with `claude-opus-5-6` for Claude Opus 5.6, and that string denotes its own pinned snapshot. IDs of this kind are known as dateless IDs.